**Do I have to fill in `agent_identity.jwks_uri`? I'm going through the self-hosted Claude Managed Agents config line by line and don't want to miss one.**

Usually not. This setting is the URL that the issuer's discovery document gives for the key set of your agent tokens, and it defaults to `<issuer>/.well-known/jwks.json`. Leave it alone if the key set lives under the issuer URL. Set it (or `CMA_AGENT_IDENTITY__JWKS_URI`) only when you host the key set somewhere else, and in that case give the same value to `export-issuer` as well. Whenever the keys change, refresh the key set at every URL that serves your keys, not only the one in this setting.